One week brings a product counsel three different needs: a morning overview, background on a narrow legal question, and a fast summary when a supplier dispute starts unfolding. A single command in Anthropic's Legal Productivity Plugin serves all three. `/brief` generates contextual briefings for legal work, and the word after it selects the mode:

```
/brief daily          # Morning brief of legal-relevant items
/brief topic [query]  # Research brief on a specific legal question
/brief incident       # Rapid brief on a developing situation
```

She uses `/brief daily` for the morning overview. For the narrow question she runs `/brief topic` and puts her question in place of `[query]`. When the dispute is still developing, `/brief incident` gives the rapid version. These briefings assist her work without being legal advice, and the plugin's disclaimer says that conclusions should always be verified with qualified legal professionals.